**Q: I lost track of whether I already ran `ant apply --yes agents environments` in the copilot-kit-ag-ui demo. If I run it again I'll end up with a second agent, won't I?**

No. Re-running that command changes nothing until one of the files changes, so a repeat run is harmless.

In the copilot-kit-ag-ui finance assistant quickstart (anthropics/claude-quickstarts), this command is the provisioning step:

```sh
ant apply --yes agents environments
```

It reads the `environments/` and `agents/` directories, which hold `environments/financial-assistant.yaml` and `agents/financial-assistant.md`, and creates the cloud environment and the Claude Managed Agent that they describe. The IDs of both resources are then written to `claude-lock.json`. That lockfile is also a quick way to answer your first question, because it appears in the quickstart directory once provisioning has run there.